**I work on software supply chain security and I'm new to Claude. Is there a way to include Claude usage in that kind of monitoring?**

Safeguard is the integration aimed at that area. It connects to the Claude Compliance API, the interface that lets security and compliance platforms monitor Claude activity, and it monitors Claude usage as part of AI-native software supply chain security. Safeguard surfaces vulnerabilities and risks, with AI-driven remediation across the lifecycle.

You need a Claude Enterprise plan or a Claude Platform account to use the Compliance API. In a Claude Enterprise organization, only the Primary Owner can switch it on, after which you create an access key and follow the Safeguard setup guide.